A researcher named Omar wants both the spoken audio and the written transcript from his team's Zoom design reviews. Reading sample code, he finds a single number where he expected a list of things to request. The code is the low-level RTMS connection example in the Zoom plugin, part of Anthropic's knowledge-work-plugins repository. In that example, `media_type` values work as flags that are combined into one number. AUDIO is 1 and TRANSCRIPT is 8, so requesting both gives 9. The field sits in the signaling handshake, the `msg_type: 1` message sent when the socket opens:

```javascript
media_type: 9  // AUDIO(1) | TRANSCRIPT(8)
```

With that value in his handshake, Omar asks for audio and transcript together.